Work that usually calls for senior expertise, such as a security audit, a performance optimization effort or a complex refactor, can be handed to an AI agent while a developer reviews and guides the approach. That is Anthropic's claim, and it rests on the agent's ability to keep going when the route to a solution is unclear. It appears in Anthropic's article on the benefits of agentic coding, where systems like Claude Code execute entire tasks autonomously.